**Where a `slws_` identifier goes**

Identifiers for Slack workspaces in the Claude API's Claude Tag endpoint for reading a workspace are strings starting with `slws_`. To fetch a workspace and its settings, a caller places that string in the URL path, as the final segment of `GET /v1/organizations/claude_tag/slack_workspaces/{id}`. That segment is the `id` path parameter of Get Slack Workspace, which is a beta endpoint.